**My skill in `~/.claude/skills` works in every repo on my laptop, so I assumed it follows me everywhere. Why is it missing in a cloud session?**

A skill saved there is a personal skill, and its scope is the machine it lives on. Claude Code reads personal skills from:

```text
~/.claude/skills/<skill-name>/SKILL.md
```

They load in all of your projects on that machine, which is why every local repository sees yours. They do not load in Cowork sessions or cloud sessions, so the gap you noticed is expected behavior. The skills that do reach Cowork and cloud sessions include those enabled for your claude.ai account, which also load in terminal sessions where you sign in with that account.